**Which MCP events traffic mirrors arguments into headers**

Refreshing a webhook subscription over Streamable HTTP counts like any other `events/subscribe` call in SEP-3415, the Model Context Protocol Events extension proposal created 2026-10-05. That call, along with `events/poll`, `events/stream` and `events/unsubscribe`, MUST include a header for every `x-mcp-header`-annotated property that is given a value in `params.arguments`. Support for the annotation is mandatory on Streamable HTTP and optional on other transports. The webhook deliveries a server POSTs to a callback URL have none of these headers, since they are not MCP requests. The headers take the form `Mcp-Param-{Name}`.